Next quarter, a newsroom's fact-checking agent moves from the Claude API to Microsoft Foundry, and a sister publication will run a copy on Google Cloud. The agent is told up front how many tokens each investigation may use, and the team lead needs to know whether that pacing is offered in the new locations.

The feature involved is task budgets, an advisory token allowance for a full agentic loop. It is offered on the Claude API, Claude Platform on AWS, Claude Models on Google Cloud (Anthropic managed and Google managed alike) and Microsoft Foundry. Its status is beta on every one of these platforms, and it requires the beta header `task-budgets-2026-03-13`. In the Python SDK, the header goes into the `betas` argument of a call such as `client.beta.messages.stream`:

```python
betas=["task-budgets-2026-03-13"]
```